Suppose an upload through the Plugins API on Claude Platform failed with a `5xx`, and you now see a plugin or version that might have come from that attempt. Deciding whether it is yours takes your key's ID, which any earlier upload made with that same key can show you. Compare the ID with the creator recorded on the object. The match you want is a `created_by` value that is an `api_actor` whose `api_key_id` equals your key's.